**Tuned and mocked Claude clients need edits for SDK 1.x**

Projects that shape the HTTP side of their Claude API client with objects, whether for timeouts, limits, a real transport or a mock one in tests, cannot pass those objects through unchanged when the `anthropic` Python SDK moves from 0.x to 1.x. Anything of that kind made with `httpx` counts as a breaking change. The class names stay, and only the module differs: write `httpx2.Timeout`, `httpx2.Limits`, `httpx2.HTTPTransport(...)`, `httpx2.AsyncHTTPTransport` and `httpx2.MockTransport`, taken from the fork of `httpx` that 1.x depends on.